**Runtimes that may download imports in a Claude directory plugin**

Running a file can itself bring in outside code if the runtime downloads the file's imports. The Claude plugin directory's scan treats this as a problem in hooks, skill lines, and scripts, and reports **Installs code in a way the directory can’t check**. New plugins and updates that add the command are refused when the organization has Verified status, though what is already live can stay. The two runtimes named are `deno` and `bun`, and the accepted replacements are `node` and `bun --no-install`.